Two distinct human approvals are needed by default, a number controlled by `required_approvals`. Commits are marked agent-authored when the committer email is in `agent_emails`, and a PR author or approving reviewer is treated as an agent when the login is in `agent_logins`. The defaults, written out:

```yaml
with:
  required_approvals: 2
  agent_emails: noreply@anthropic.com
  agent_logins: claude[bot],claude-code[bot]
```

Logins placed in `excluded_approvers`, which starts empty, never have their approvals counted. The token, supplied through `github_token` (default `${{ github.token }}`), must have `statuses:write` plus `pull-requests:write`. These inputs belong to Agent Approval Check in anthropics/claude-code-action.